**Outcome-first prompts in Claude Code**

An outcome-first prompt tells Claude Code what result is wanted and why, and leaves the question of where to edit to Claude, which can explore the codebase itself. A good example is: "Users with no email are crashing the validation step. Make it handle that gracefully and add a test." The weaker, step-by-step version of the same request reads: "Open `userService.ts`, find the `validate` function, add a null check on line 42." The first prompt describes the problem and the goal, while the second dictates each move.